# Decision guide: picking a version of an Anthropic-provided tool

On the Claude API, the `type` of most Anthropic-provided tools ends in a `_YYYYMMDD` date. Anthropic issues a new dated version when a tool's behavior, schema or model support changes, and keeps the older ones available so that existing integrations go on working. A later date means different things for different tools, so the question to ask depends on the tool.

**Web search and web fetch: which capability do you need?** Old and new versions are all current.

| Capability added | Version |
| --- | --- |
| Dynamic content filtering | `web_search_20260209`, `web_fetch_20260209` |
| Cache-bypass option | `web_fetch_20260309` |
| Response-inclusion control | `web_search_20260318`, `web_fetch_20260318` |

**Code execution: what must the sandbox do?** The legacy `code_execution_20250522` handles Python alone. Bash and file operations came with `code_execution_20250825`. Programmatic tool calling from within the sandbox came with `code_execution_20260120`. In `code_execution_20260521`, the tool description discloses the per-cell time limit.

**Text editor: which model do you target?** Choose `text_editor_20250728` for Claude 4 and later models, and `text_editor_20250124` for earlier models.

**Tool search: which algorithm do you want?** `tool_search_tool_regex_20251119` and `tool_search_tool_bm25_20251119` shipped together as two variants, and neither replaces the other. Each also has an undated alias, `tool_search_tool_regex` and `tool_search_tool_bm25`, that resolves to the latest dated version.

Before settling on any version, confirm that your model supports it, since support varies by tool and by tool version. For web search and code execution, your code can check through the Models API whether a model accepts the tool.